# Which curl command deletes an external key config on my platform?

Delete External Key is a beta organization endpoint of the Claude API that removes an external key config. Every variant uses the `DELETE` method and a URL ending in `/v1/organizations/external_keys/$EXTERNAL_KEY_ID`. The host and the credentials depend on how you reach Claude.

**If you call the Claude API directly,** send your API key as a bearer token to `api.anthropic.com`:

```bash
curl https://api.anthropic.com/v1/organizations/external_keys/$EXTERNAL_KEY_ID \
    -X DELETE \
    -H 'anthropic-version: 2026-10-21' \
    -H "Authorization: Bearer $ANTHROPIC_API_KEY"
```

**If you use Claude Platform on AWS,** sign the request with AWS SigV4. The region appears in both the host and the signing string, and the request adds a session token header and an `anthropic-workspace-id` header:

```bash
curl https://aws-external-anthropic.$AWS_REGION.api.aws/v1/organizations/external_keys/$EXTERNAL_KEY_ID \
    -X DELETE \
    -H 'anthropic-version: 2026-10-21' \
    --aws-sigv4 "aws:amz:$AWS_REGION:aws-external-anthropic" \
    --user "$AWS_ACCESS_KEY_ID:$AWS_SECRET_ACCESS_KEY" \
    -H "x-amz-security-token: $AWS_SESSION_TOKEN" \
    -H "anthropic-workspace-id: $ANTHROPIC_AWS_WORKSPACE_ID"
```

**If you use Google Cloud (Anthropic managed),** the URL starts at `claude.googleapis.com` and names your project. The bearer token is an application-default access token printed by gcloud:

```bash
curl https://claude.googleapis.com/v1/projects/$ANTHROPIC_GOOGLE_CLOUD_PROJECT/locations/global/claudeOrganization/invoke/v1/organizations/external_keys/$EXTERNAL_KEY_ID \
    -X DELETE \
    -H 'anthropic-version: 2026-10-21' \
    -H "Authorization: Bearer $(gcloud auth application-default print-access-token)"
```

Two of the three commands, the direct one and the Google Cloud one, authenticate with an `Authorization: Bearer` header. Only the AWS command carries a workspace header. All three send `anthropic-version: 2026-10-21`, although the endpoint treats `anthropic-version` as an optional string header. On any platform, the delete is rejected while a workspace still references the config.